**I assume a Claude Code subagent's instructions get pulled into my main chat once it's called, like a skill's body does. Correct?**

No, that is where the two differ. At session start, Claude Code loads only a subagent's name, description and tool list. The body, which serves as the subagent's system prompt, never enters the parent conversation at all, even after the subagent is used. Claude calls the subagent through the Agent tool and passes it a prompt string. The subagent then works in a fresh context window of its own. What comes back to your main session is just its final message, often the aggregated result of many subtasks, together with metadata.